Whether training is on or off for a teacher's account is a question that Anthropic answers directly for verified teachers: it is off. This applies to verified teacher accounts in Claude for Teachers, the offering that Anthropic made free for verified K-12 educators in the US. Anthropic stated the training setting in the same changelog entry that announced the free access.